**Q: My editor wants to cut the backstory and quirks from our Claude-powered radio host character, calling them decoration. What's the argument for keeping them?**

Those details do two jobs. A detailed description of personality, background and specific traits or quirks helps the model emulate the character's traits, and it helps the model generalize them.

Emulating means reproducing the traits that you describe, such as a host who is dry-witted and fond of old jazz records. Generalizing means carrying those traits beyond the exact cases that you wrote down. The recommendation for role-based Claude applications is to provide this detail when you set up the character, and the system prompt is where the role and personality are defined. The backstory and quirks are therefore part of how you get consistent responses from the character.